**The shortest text payload Notion accepts, and which field to read back**

Displaying text fetched from Notion calls for the `plain_text` field, while code that needs the structure reads `.text.content` plus `.annotations`. Going the other way, unformatted text can be sent with neither a `type` nor any annotations, since the first falls back to `text` and the second to off. What remains is `[{"text": {"content": "..."}}]`, which the notion plugin's notion-api reference in anthropics/claude-tag-plugins gives as the minimal form of a rich-text array.